**Messages that open with bracketed explanatory text**

Two kinds of message in a Claude Enterprise local session transcript start with a bracketed `text` block flagged `truncated: true`. One kind is written by the Compliance API messages endpoint itself, like `[system prompt content not shown]` in place of the system prompt. The other is assistant history sent by the client for which no captured response matched, leaving its author unverified. The message's `provenance.type` separates them: endpoint-generated records are `synthetic_marker`, and unmatched client-supplied history is `client_asserted`.